A code-review bot calls Claude through the Amazon Bedrock InvokeModel API. It analyzes a pull request thoroughly, then fields small requests such as shortening a comment. The maintainer wants those later turns handled more lightly and needs to know which models allow that.

Per-message effort changes the effort level partway through a conversation. The bot adds a `role: "system"` message with empty `content` and the new level in `output_config.effort`, keeping the top-level value fixed so the cached prefix continues to match.

The InvokeModel API falls under Amazon Bedrock (`bedrock-runtime`), where the feature is in beta on six models: Claude Fable 5.2, Claude Mythos 5.2, Claude Fable 5.1, Claude Opus 5.6, Claude Opus 5.5 and Claude Sonnet 5.6. The maintainer picks one of those and places `mid-conversation-output-config-2026-07-01` in the `anthropic_beta` array of the request body.